A wedding planner wants a generated Notion page for each client, with plain text, indented bullet points, a tickable checklist and a highlighted note marked with an emoji. Her freelance developer asks how many different JSON shapes that requires.

Few are needed. The Notion API reference in Anthropic's claude-tag-plugins repository (notion-api skill) shows that `paragraph`, `bulleted_list_item`, `numbered_list_item`, `toggle` and `quote` blocks share the payload `{rich_text, color, children?}`. Nesting list items makes sub-items, which gives the indented bullets. The checklist uses `to_do`, which adds `checked`. The highlighted note uses `callout`, which adds `icon`, given as either `{emoji}` or `{external:{url}}`.

```json
{"type": "to_do", "to_do": {"rich_text": [{"text": {"content": "Book florist"}}], "checked": false}}
```

One helper that builds `rich_text` can serve all seven block types.